**Decision guide: exported profile or configuration template for Claude Desktop?**

Start with one question: where will you type the values?

**If you type them in the app**, build the full configuration in Claude Desktop, export it as a profile, and deploy it with Jamf, Intune, Group Policy, or any mobile device management (MDM) tool. The profile contains your organization's complete configuration, and each targeted device receives the same settings.

**If you type them in your management console or profile editor**, export a configuration template. A template contains no values. It only lists the settings that a device management tool is able to set for Claude Desktop.

For a template, the next question is which devices it must cover. The **Developer → Export Configuration Template…** window has two checkboxes under **Settings to include**:

| Your devices | Select |
| - | - |
| Use Anthropic's models through claude.ai | Standard Claude Desktop |
| Use your organization's inference provider | Third-party inference |
| Some of each | Both, so a single template covers the fleet |

That answer also decides where to export from. The in-app configuration window has an **Export** menu that offers the same ADMX (Group Policy) template and Profile Manifest, but with third-party settings only. Standard Claude Desktop settings require the **Developer** menu route.

With a template that covers both modes, read the help text before setting anything. It states when a setting applies in only one mode, and when setting it opens Claude Desktop in third-party mode. Settings appear under display names; the ADMX template gives the underlying key in the help text.